**Q: Am I right that the scientific-problem-selection skill compares living systems to people moving through Grand Central Station?**

Yes, the comparison appears in Intuition Pump #4, "Static vs. Dynamic Understanding", one of the idea-generating prompts in that skill from Anthropic's Bio-Research plugin. The prompt holds that biologists understand "parts lists" but rarely understand dynamic processes. Its key insight is that most observations come in a single-timepoint, single-perturbation format, even though biological systems are dynamic. To convey that dynamism it offers two images: humans flowing through Grand Central Station and money moving through financial systems.